Who can arrange for an organization's own server to approve or reject governed prompts before Claude runs inference on them? The organization has to be on Claude Enterprise, because no other organization has the feature. The person doing the setup has to be an Owner or a Primary owner, since those are the only roles in claude.ai with the `organization:manage` permission that configuration requires. When both conditions are met, the organization can connect its AI security server through the feature called Inference hooks.